Ten messages into a planning chat, a seventh-grade teacher types only, "Make me tomorrow's lesson." Near the start he had mentioned that his students rush the cool-down. Will the plan fit his curriculum, which he never named?

The math reference of Anthropic's `k12-lesson-plan-creation` skill covers this case. Before asking anything, Claude is told to judge whether the teacher likely uses Illustrative Mathematics (IM), looking anywhere in the conversation and not just at the current prompt. The signals are an explicit name ("IM", "Illustrative Mathematics", "IM 360"), IM-specific terminology (MLRs, cool-down, "Stronger and Clearer Each Time", IM unit or lesson references), or context that makes IM use probable.

With any signal present, the lesson is treated as "IM-confirmed" and Claude proceeds. With none, it is "not IM-confirmed". His earlier word "cool-down" is on the terminology list.